**We've invested heavily in perimeter security over the years. Anthropic's Zero Trust guide for agents says that's still enough, right?**

It says the opposite. Anthropic's guide "Zero Trust for AI agents" argues that perimeter-based cybersecurity defenses can't keep up with modern threats. It adds a second point: the threats themselves are accelerating. The guide ties that acceleration to frontier AI models, which it says are compressing the time between a vulnerability and an exploit from months to hours. In place of reliance on the perimeter, Anthropic's guide shows how to apply Zero Trust to agentic deployments, and it favors agent deployments that were architected for breach from day one.